**Refreshing Google Cloud credentials from Claude Code**

Google Cloud credentials can be refreshed in Claude Code by a command that you supply, configured in user, project, local, or managed settings. The key for this is `gcpAuthRefresh`. Its Bedrock counterpart is a different key, `awsAuthRefresh`, which refreshes expired Bedrock credentials in `.aws` with a command of your own.